Right after Ravi moved his company's agent from one server to two, users began reporting that their chat history came and went between page loads. A conversation started in the morning was missing whenever the other machine answered.

The cause lies in how the Claude Agent SDK stores sessions: each conversation is written as a JSONL transcript on the local disk, under `~/.claude/projects/`. Python functions such as `list_sessions()` and `get_session_messages()` (`claude-agent-sdk` v0.1.51 or later) are file operations on that directory. Sharing sessions across machines takes one of two approaches. Ravi can sync the transcript files between hosts, or he can index session IDs and messages into a store of his own. For the second, he collects the data on the machine that holds the files:

```python
for s in list_sessions(directory=PROJECT_DIR):
    msgs = get_session_messages(s.session_id, directory=PROJECT_DIR)
    save_to_my_store(s.session_id, msgs)  # Ravi's own function
```